A client-side summarization prompt is the text an application sends when its own code compacts a long conversation, that is, condenses the history into a summary so the work can go on. With Claude Fable 5.1, this prompt should list what the summary has to retain, because the model responds well to being told so explicitly. Applications that rely on the Claude API's server-side compaction get this direction already, so the advice applies to harnesses that run the summarization step themselves.